A junior analyst has pulled valuation figures for four rival companies and wonders whether one list of numbers is enough for her first report on a new stock. If she follows the report template in the initiating-coverage skill, it is not. That skill belongs to the equity-research vertical plugin in Anthropic's anthropics/financial-services GitHub repository, and its template marks the layout of the trading comparables table, titled "Comparable Companies Analysis", as a critical format: "Comp table must have two-part structure with statistical summary."

Part 1, "Individual Company Data", gives one row to each peer and one to the company being covered. Part 2, "Statistical Summary", condenses the same columns into summary rows such as the median. Her list of rivals supplies only the first half, so she still has to add the covered company's row and build the second part beneath it.